**We're sketching a plan for per-session sandboxes driven by a shell script. What's the order of work, start to finish?**

In Claude Managed Agents (beta), the spawn-script setup for one sandbox per session has three steps.

1. Build a sandbox image that has the `ant` CLI installed and uses `ant beta:worker run` as its entrypoint.
2. Write the spawn script, which forwards the session details into a fresh sandbox.
3. Start the poller on the host:

```bash
ant beta:worker poll --on-work ./spawn.sh
```

The poller is the process that claims work items. It calls your script once for each item it claims, and each call launches a sandbox for that one session. Because your script does the launching, this approach works on any platform.